**Enabling Claude in Chrome for Cowork**

Claude in Chrome lets Claude open websites in members' own Chrome during Cowork tasks. On Team and Enterprise plans where **Chat** and **Cowork** are separate options, an owner enables it by going to **Organization settings > Capabilities** and finding **Browser access**. If **Browser access** isn't shown, the owner selects **Claude in Chrome** in the settings menu instead. The admin setting alone isn't enough, because members also need the extension installed.